Deepak built a local MCP server that organizes recipe costings for his catering company. His staff already want it, and now he wonders how strangers could discover it through a directory listing.

These two goals call for different routes. Packaging the server as an MCP Bundle (`.mcpb`), a zip archive that Claude Desktop installs in one click, suits internal use or private distribution, so it is the right way to give the tool to his staff. It is the wrong route to a listing: desktop extension listings in the directory are deprecated, and the directory no longer accepts MCPB submissions. For a directory listing, Deepak has two options. He can build a remote MCP server, which reaches people on every surface, or he can include his local server in a plugin.